Invoicing clients by the number of model calls seen in the tracing tool looked like a shortcut for a small company that sells AI-written real-estate listing descriptions. Then one client's count came up a few requests short of the app's own records, and the founder asked whether the missing traces could be requested again.

They can't. The Claude API's OpenTelemetry export, which sends a span for each model request and each tool use it runs to a configured destination, is best effort. A span can be lost before delivery, and the API can't send a lost span again. Retries exist for certain failed deliveries, such as timeouts or `5xx` responses, but only a limited number of times.

Counts can also err upward, because a destination may receive one span more than once. The app's own records are the better basis for invoices.